Using customer-owned storage with the Enterprise Frontier Safeguards (EFS) beta on Claude Platform changes several things. Anthropic Human Review has to be off, which leaves the review of Safety Cases to people at the customer's organization. Access Transparency, which records Anthropic personnel access to covered data, can be turned on permanently. The bucket should be planned for one Anthropic organization only. The choice is partly reversible: the customer can change the bucket or stop using it, but stopping removes the workspace from EFS.